Asking for HTTP details in the Anthropic Java SDK does not mean giving up the typed result. An application can send a Claude API request with the `withRawResponse()` prefix, inspect the status code on the returned `HttpResponseFor<Message>`, and still obtain a deserialized `Message` from that same object.

```java
HttpResponseFor<Message> message = client.messages().withRawResponse().create(params);
int statusCode = message.statusCode();
Message parsedMessage = message.parse();
```

The method that performs the deserialization is `parse()`.